`handle`, the Python webhook handler in the wake pattern for a Claude Managed Agents self-hosted worker, branches on the type of the verified event:

```python
async def handle(raw: bytes, headers: dict[str, str]) -> dict:
    event = client.beta.webhooks.unwrap(raw.decode(), headers=headers)
    if event.data.type != "session.status_run_started":
        return {"status": "ignored"}
    asyncio.create_task(drain())
    return {"status": "accepted"}
```

Other event types are ignored. A run-started event schedules `drain()`, the coroutine that empties the environment's work queue, and is reported as accepted without waiting for it. If your web framework might garbage-collect the task, store a reference to it.